The Files API and the Skills API on Claude Platform are both out of beta, and requests to them need no beta header. This sets them apart from Claude Managed Agents, which remains in beta. One exception applies to the Files API: filtering `files.list` by `scope_id`, which lists the files of a Managed Agents session, requires the `managed-agents-2026-04-01` header.